**Questions and answers on the Code with Claude session "The Thinking Lever"**

**What does the session cover?**
Its listing on claude.com says that it "covers thinking budgets, effort levels, and the cost, latency, and quality tradeoffs involved." That makes two topics about how much Claude reasons, plus three factors that are weighed against one another.

**What are those tradeoffs involved in?**
They arise in choosing how much reasoning Claude should apply to a particular task. This is the question around which "The Thinking Lever" is organized.

**Who makes that choice?**
Developers do, according to the session's description, which calls it "a new decision" for them.

**Where does the new decision come from?**
The description credits two things: adaptive thinking and effort controls. By its account, these are what put the question of how much Claude should reason in front of developers.

**Is the question posed for all work at once?**
No. The description asks it "for a given task," so the unit under discussion is the task at hand.

**Which three factors would a developer hear about?**
Cost, latency and quality. Latency here has its usual meaning, the time spent waiting for a response. The Code with Claude listing presents all three as tradeoffs that the session covers alongside thinking budgets and effort levels.